A drug discovery scientist has a batch of designed sequences and wants to know whether they are predicted to fold onto the target. Binder-gauntlet, from Anthropic's `anthropics/life-sciences` repository, handles this in step 3, complex re-prediction, on GPU. The inputs are `sequences/<batch>.fasta`, the target sequence, and its alignment for predictors that use one. Each candidate is predicted as a two-chain complex with the target over *N* seeds, and models and confidence files go under `predictions/<predictor>/<batch>/`. The rule is one run per predictor per batch. She uses two or three predictors that see the problem differently, chosen from whichever of ESMFold2, Protenix, AlphaFold2-multimer (through ColabFold), Boltz-2 and Chai-1 she has installed. One more predictor stays unused, kept back for step 6, the final pass.